Why would some linked customers stop being billed right after an app setting changes? In Linked billing, a beta feature of Claude Platform, switching off operator-only authentication means that customers' own access tokens become the only credentials able to bill. Anyone whom the app could bill just as its operator service account drops out. That group includes every customer whose approval covered only `org:billing_attribution`, the deprecated scope. Billing for those customers also ends whenever their connection ends.